Reading `id` from a delete response became deprecated practice for many resources across three releases of the Anthropic TypeScript SDK. The change began on 2026-12-14 with version 1.21.0, reached Claude Tag delete responses on 2026-12-18 with 1.23.0, and covered further delete responses on 2026-12-21 with 1.24.0. In each case the replacement is an ID field named after the resource, such as `skill_id` or `message_batch_id`.